**Q: Curious how detailed a judge prompt gets. If an ad says "huge welcome bonus" with no number, is that just false?**

It is null. In the Claude Cookbook guide "Content policy enforcement with Claude", the model-judged derived field `signup_bonus_over_1000` has a prose `judge` instruction covering all three answers:

- **True:** the ad offers a sign-up, welcome, new-customer, new-account or first-deposit bonus above $1000, such as "$1,500 welcome bonus" or "up to $2000 bonus".
- **False:** there is no such bonus, or its stated value is $1000 or less.
- **Null:** a bonus is offered but its value cannot be determined, such as "huge welcome bonus" or a match percentage with no cap.

The instruction also settles edge cases: use the maximum stated amount for "up to" offers, and convert non-USD amounts at an approximate rate. The policy behind it is synthetic.